Compare two requests: "There's a syntax error in my primes.py file that prevents it from running. Can you fix it?" and "Can you fix my code?" The first names a file and a problem, while the second names neither, so the first gives Claude more help in finding the right file and choosing a suitable edit. Being specific in this way, about the files to look at or the issues to resolve, is the practice of providing clear context when prompting Claude with the Claude API's text editor tool, `str_replace_based_edit_tool`.